Changing the letter case of a coupon does not give a customer a second use of it in the sample shop from Anthropic's claude-cookbooks repository, and a coupon that has expired is turned down. The same set of requirements caps an order's total refunds at the amount captured for it, applies tax a single time to the goods after discounts, and holds amounts as whole cents with fractions rounded half up. These are among the money rules in tinyshop's `RULES.md`.